**Worker complains that something is already at the memory path**

*So I force-killed my worker yesterday while debugging, and today it greets me with `something already exists at the memory store's path`. This is Claude Managed Agents on a self-hosted sandbox. Can I just wipe whatever is there?*

Yes, removing the directory named in the log message is the fix, with one cost: any edits inside it that hadn't synced to the memory store are lost. The directory is a leftover from the killed worker. The SDK `EnvironmentWorker` (Python, TypeScript, Go) downloads each store to `/mnt/memory/<store-name>/`, and the old copy is sitting in that spot. For future early shutdowns of a container, send a signal that your entrypoint turns into cancellation instead of a kill, so the final upload still runs.